**A requested command that never ran**

A first test of shell access through the Claude API can look unfinished: the user asks for a file listing, and the reply holds a command rather than a list of files. That is the intended design. Claude names the command in a `tool_use` block and leaves execution to the application, which runs it in its own bash session and answers with a `tool_result` block carrying the output. A tool that divides the work this way is called a client tool, and the one for shell commands is the bash tool.